Monday's planning meeting at a museum audio-guide authoring company ends with one action item: find out what must be in place before clients can ask Anthropic to stop retaining their data.

For a Claude API vendor whose end customers (its own clients) apply to Anthropic for zero data retention (ZDR) on Covered Models, four prerequisites come first:

1. The organization that serves end customers has a Legacy ZDR arrangement. The account team is the contact if it has none.
2. Anthropic has approved the vendor's company for Enterprise Frontier Safeguards.
3. An organization exists that creates user profiles and enrollment links: on the Claude API, set to **Customer use** in the Verification Portal, and without HIPAA readiness.
4. An admin is available who can accept the terms in the Verification Portal.

The terms in question are the Platform Zero Data Retention terms, and they can be accepted before the company's approval arrives.